**Q: When Claude Code's PowerShell tool complains about an invisible character, do I have to hunt it down myself or will Claude deal with it?**

It depends on where the command came from. The PowerShell tool refuses commands that contain U+FEFF (byte order mark) or U+180E (Mongolian vowel separator), and there are two cases.

If Claude wrote the command, you have nothing to fix, because the error message tells Claude how to rewrite it.

If the command comes from a skill or command file, the character is in that file. You can recognize this case because the invisible-character message follows the line `No shell command in <name> was run`. Here the character has to be found in the skill or command file and removed.